**Why do two benchmarks point in opposite directions?**

*I saw one figure saying programmatic tool calling is 38 percent cheaper and another saying 8 percent pricier. One has to be wrong.*

Both come from Anthropic's internal evaluations on a production Claude model, and they cover different workloads. Programmatic tool calling, the Claude API feature in which Claude calls tools from code in a code execution container (`code_execution_20260120` or later), produced these results:

* **75-tool project-management agent benchmark:** billed input tokens fell by roughly 38 percent, and task accuracy did not change.
* **τ²-bench (airline, retail and telecom domains):** scores stayed the same and cost rose roughly 8 percent. Each turn there makes one or two sequential tool calls.

The second result shows that sequential single-call workflows do not benefit.